**Customizing and sharing `/system-design`**

`/system-design`, a skill in the Engineering plugin for Claude, is a starting point that can be customized with your own practices and expertise. A finished task can also be saved as a skill of your own. Either takes a few minutes of conversation in Claude Cowork, for example:

```
Make what we've done in this task so far into a skill, or edit the /system-design skill with my feedback.
```

The customized skill carries the team's template, prior-art sources and reviewers' standing questions. Sharing it with teammates means every RFC (design proposal) arrives in the same shape.